A lender asked to help fund a buyout wants a quick read on how much the target already owes. In S&P Global's IB/M&A tear sheet, from the tear-sheet skill in anthropics/financial-services on GitHub, a compact Capital Structure sub-table sits below the financial summary. It lists Total Debt, Cash & Equivalents, Net Debt, Net Debt / EBITDA (shown as a multiple, X.Xx) and S&P Credit Rating. Claude is told to draw these from balance sheet data already retrieved, and to omit the credit rating row if the rating is unavailable. The skill describes the sub-table as standard in any banker's company profile, since total debt, leverage ratio and credit rating tell a buyer what the financing picture looks like.